**I'm new to self-hosted Claude Managed Agents. What do I actually write in the config so it can send alert emails?**

Add a `mail` block and a console address to the server's settings file:

```yaml
mail:
  host: smtp.example.com
  from: cma-server@example.com
  recipients:
    - alerts@example.com
  username: mailer
console:
  url: https://cma.example.com
```

Here `host` is your SMTP server, `from` is the sender address, `recipients` lists who gets the alerts, and `username` is the SMTP sign-in name. The emails link to the address in `console.url`, where people open the console on your server; without it, alerts have no link.

If the file already has a `console` section, put `url` inside it. The password stays out of this file and is set as the environment variable `CMA_MAIL__PASSWORD`.